**Three approval behaviors you can inherit without choosing one**

Memory writes and deletes go through with no approval, while built-in and MCP tool calls may run, wait, or be denied. That is what an agent inherits in Claude Managed Agents on Amazon Bedrock, a beta service, when its toolsets set no permission policy. The memory behavior is the `always_allow` policy, and the mixed behavior is `auto`. If `auto` isn't available, every built-in and MCP call waits for approval under `always_ask`. To pick a policy yourself, set it in the toolset's `default_config` field, spelled `defaultConfig` in Java and PHP and `DefaultConfig` in C# and Go.